**`"insert_line": 0` in a docstring edit**

`"insert_line": 0` tells an application that Claude's `insert` command targets the beginning of a file. Claude's text editor tool (`str_replace_based_edit_tool` in the Claude Messages API) uses it to give a Python file a module docstring. The `input` of such a call looks like this, with the docstring shortened:

```json
{
  "command": "insert",
  "path": "primes.py",
  "insert_line": 0,
  "insert_text": "\"\"\"Module for working with prime numbers.\n...\"\"\"\n"
}
```

The triple quotes appear escaped because `insert_text` is a JSON string.